Six methods have to be implemented by a Windows listener class that receives Zoom Meeting SDK authentication events, says the Zoom plugin's guide in Anthropic's knowledge-work-plugins repository. Five of them are cross-platform: `onAuthenticationReturn`, `onLoginReturnWithReason`, `onLogout`, `onZoomIdentityExpired` and `onZoomAuthIdentityExpired`. The remaining one, `onNotificationServiceStatus`, exists only on Windows but is mandatory there. The interface that declares them, in `SDK/x64/h/auth_service_interface.h`, is IAuthServiceEvent.